# Design note: an MCP server whose offerings change while Claude Code is connected

An MCP server does not have to keep a fixed set of tools, prompts, and resources. It can alter them during a connection and announce the change with a `list_changed` notification. A server author should know four things about how Claude Code responds.

**The response depends on how Claude Code runs.** An interactive terminal session fetches the updated list from the server with no reconnect. Non-interactive mode with the `-p` flag and the Agent SDK refresh only the tool list, so a newly added prompt or resource is not picked up from the notification there.

**A failed refresh loses nothing.** When the refresh request fails, Claude Code holds on to the tools, prompts, and resources it discovered earlier until a later refresh succeeds. The server may therefore be working with a client whose list is out of date.

**On protocol revision 2026-07-28, notifications arrive over a stream.** Claude Code's v2 client runtime holds that stream open and reopens it after it closes. A stream that closes repeatedly is costly: Claude Code can wait about six hours before trying again, or give up for that connection. The last fetched lists stay in place until the stream reopens, and a user who wants the changes sooner reconnects the server from `/mcp`.

**Supporting the new revision doesn't guarantee it is used.** When a user starts Claude Code v2.1.323 or later with `MCP_SDK_GENERATION=v1` (compatibility mode), all servers get the handshake from before revision 2026-07-28, regardless of `MCP_PROTOCOL_NEGOTIATION`, and tool calls are not turned into MCP tasks. To rule this out, have the user run `claude --debug-file /tmp/claude-debug.log` and look for `mcp runtime arm` in the file. The ending `(source: env_v1_compat)` marks compatibility mode.